**Q: An outside reviewer will look over our Claude Enterprise access setup. They should see everything about users and groups but change nothing. What kind of key fits?**

Give them an Enterprise Admin API key with the `read:org_audit` scope. It's read-only, and it can call each `GET` endpoint in Claude Enterprise user management: members, invites, groups, group members and custom roles.

If the review covers less, two narrower read scopes are available:

- `read:members` covers `GET` on members and invites, and the custom-role endpoints accept it too.
- `read:rbac_groups` covers `GET` on groups.

A reviewer who only checks the member list and role permissions could work with `read:members` alone. One who also inspects groups needs both narrow scopes or the single `read:org_audit` scope.